Teachers who use a curriculum-planning tool pick a Claude model from a dropdown. The developer wants to show a "finish this unit plan" button only for models that can pick up a stopped turn.

The feature behind that button is Resumable Messages, a Claude Platform beta (header `resumption-2026-10-08`) that continues a stopped turn with a resumption token. The dropdown's model IDs can be checked against the supported set:

| Family | Supported model IDs |
|---|---|
| Fable | `claude-fable-5-2`, `claude-fable-5-1`, `claude-fable-5` |
| Mythos | `claude-mythos-5-2`, `claude-mythos-5-1`, `claude-mythos-5` |
| Opus | `claude-opus-5-6`, `claude-opus-5-5`, `claude-opus-5`, `claude-opus-4-8` |
| Sonnet | `claude-sonnet-5-6`, `claude-sonnet-5-5`, `claude-sonnet-5` |
| Haiku | `claude-haiku-5-5` |

That makes fourteen models. `claude-opus-4-8` is the only version 4 model among them, and `claude-haiku-5-5` is the only Haiku model. Support doesn't guarantee a token at every stop, so the button should also depend on the response having one.